A bucket that receives no more writes is still in use: Anthropic reads the data stored there and deletes data that has expired. Its grants on your Google Cloud bucket therefore stay in place for a while under the Enterprise Frontier Safeguards (EFS) beta. Two things come before removing them. Disable every pipeline that applies the Terraform setup file, as `terraform apply` would recreate the grants. Then wait for the Anthropic account team to confirm that Anthropic is done with the bucket.